A two-minute blip can leave an alert red ten minutes after it ended if the monitor evaluates over a 15-minute window, so a red monitor does not show how long a problem lasted. The remedy is to look at the raw data at its native resolution and report the true duration. Recovery should also be checked before an investigation starts; if the signal is already back to normal, that gets announced right away, and then comes the decision on whether an explanation is still needed. Both rules appear in the investigation checklist of `incident-investigate`, a skill in Anthropic's claude-tag-oncall plugin.